**The promise returned by `startup()`**

`startup()` in the TypeScript Agent SDK returns `Promise<WarmQuery>`. The promise resolves once the Claude Code subprocess has spawned and completed its initialize handshake, giving a `WarmQuery` handle that accepts a prompt later. On rejection, check the error for a `startupFailureReason` property, which holds a `startup_failure_reason` value. The property is untyped, and it requires Agent SDK v0.3.312 or later.

```typescript
import { startup } from "@anthropic-ai/claude-agent-sdk";

try {
  const warm = await startup();
} catch (error) {
  console.error((error as any).startupFailureReason);
}
```